Claude Frontier Academy, Anthropic's nomination-only program for building hands-on skills with Claude, has an initial investment of $100M. It starts with the Frontier Deployed Engineer (FDE) Residency. Anthropic's stated target is 10,000 Frontier Deployed Engineers by the end of 2027, and it says additional programs are to be announced in 2027.